An executive assistant has been using Claude to look up past Zoom calls. Today his manager cancels one appointment and wants another moved, so he asks Claude to remove the first and change the time of the second.

The zoom-mcp skill in the partner-built Zoom plugin of Anthropic's knowledge-work-plugins repository tells Claude to send such requests elsewhere. It calls them deterministic operations and lists four examples: create a meeting, reschedule a meeting, update meeting settings and delete a meeting. These are routed to the plugin's rest-api skill, at `rest-api/SKILL.md`.

The stated reason is that Claude should not assume the current Zoom MCP surface, meaning the set of Zoom MCP tools now on offer, exposes meeting CRUD (create, read, update and delete operations). Both of the assistant's requests appear on the list, so both go to the rest-api skill.